The Claude Team plan can become a user's only account even after a separate upgrade, meaning one where the in-place upgrade was declined and the personal account was kept. Two actions are required to reach that state: the user cancels the paid individual subscription and deletes the individual Claude account.